The technician who looks after a university lab has a mixed set of Linux computers. Some run Ubuntu and some run Debian, and they do not all share the same kind of processor. Before researchers ask for Claude on their machines, he wants to know which ones qualify.

The Claude Desktop beta for Linux, which Anthropic announced on June 30, 2026, runs on two distributions, Ubuntu and Debian, and on two processor architectures, x64 and arm64. His check for each machine has two parts: whether the operating system is Ubuntu or Debian, and whether the processor is x64 or arm64. A computer that passes both falls within the platforms Anthropic named. On those machines, installation means adding Anthropic's apt repository and then running `sudo apt install claude-desktop`.